**New to this. Apparently I need an "org:admin" token to list service accounts on the Claude API. Where does that come from?**

There are two sources for it. The first is the `ant` command line:

```bash
ant auth login --scope org:admin
```

The second is a workload identity federation (WIF) rule. Either route gives you what `GET /v1/organizations/service_accounts`, the List Service Accounts endpoint, asks for: an OAuth access token whose scope is `org:admin`.

Note the `--scope org:admin` part of the login command, since the scope is what the endpoint requires. An Admin API key is not a substitute for this token, because the endpoint does not accept Admin API keys.